**Does automatic prompt caching on the Claude API handle data differently from explicit breakpoints? Are cached prompts written to disk?**

Both modes get the same treatment: each is eligible for ZDR (zero data retention), with restrictions applying to Covered Models. Anthropic does not store the raw text of your prompts or Claude's responses, unless a model's own data retention requirements apply or storage is needed to comply with law or combat misuse.

The cached material consists of KV (key-value) cache representations and cryptographic hashes of the cached content. These live in memory only and are not stored at rest. An entry has a minimum lifetime of 5 minutes (standard) or 1 hour (extended). Once that passes, deletion is prompt, though not immediate.